**Q: I've wired several tools into my Claude API project. What's a good way to check that they work together?**

Send a request that requires more than one tool. The Claude Academy course "Building with the Claude API" tests its Python reminder system with this prompt:

"Set a reminder for my doctors appointment. Its 177 days after Jan 1st, 2050."

The user supplies an offset instead of a finished date, so the request forces two steps. Claude must first calculate the date with `add_duration_to_datetime`, the tool that adds a duration to a date and time. Claude must then set the reminder with `set_reminder`. For your own project, write a comparable prompt that needs several of your tools, then examine the conversation history to see which calls were made.